Writing a new NDA, lease, contract, agreement or similar document, and changing a clause in a drafted agreement, are requests that one skill in the AI Lawyer plugin is meant to serve. Working with AI Lawyer, it covers producing the draft, revising it and exporting it. On the Claude marketplace listing, that skill is named document-drafting.